**Q: My manager wants milestones for a project that customizes Claude to our firm's summary style through extra training. What phases should go on the plan?**

What you are describing is fine-tuning, which is currently available only through Amazon Bedrock. For legal summarization it breaks into four phases, in this order:

1. **Identify errors.** Gather cases where Claude's summaries were inadequate.
2. **Curate a dataset.** Pair the original legal documents from those cases with corrected summaries.
3. **Perform fine-tuning.** Retrain the model on that dataset so that its weights and parameters are adjusted.
4. **Improve iteratively.** Keep adding examples where Claude still underperforms.

Put the fourth phase on the plan as recurring work, since fine-tuning is not a one-time process.